Anonymous sessions leave the Epilepsy Foundation without a lot of the usual analytics for Sage, its AI epilepsy assistant, because nobody is tracked from one visit to the next. To understand what was happening in those conversations anyway, and to do so at scale, the Foundation's Chief Technology and Innovations Officer, David-Alexandre Jost, relied on a weekly report describing the behaviors appearing inside Sage. He told Anthropic that he produced the report with Claude Opus.